When an app's verification, sign-up, invite, password-reset, magic-link or login-code emails fail to show up, one case to consider is an email provider, such as Amazon SES, that is in sandbox or test mode. The Proxy Mail QA plugin in the Claude marketplace covers that case in a skill that, by the listing's account, finds the reason and fixes the cause. That skill is `email-delivery-troubleshooting`.